A plumbing contractor named Isaac uploads a PDF of a supplier invoice with a smudged total. He wonders whether Claude will fill in a likely amount, and whether it might change his records along the way.

The README for Anthropic's Small Business plugin lists two safeguards that apply. The first is "No invented numbers": a figure that can't be read is reported as unreadable and is never guessed. Under that rule, an unreadable total on Isaac's invoice gets flagged to him instead of replaced with an estimate. The second is "Your data stays yours": the plugin's skills read what they need for the run and write only what the user approves. Isaac's records change only when he has approved the write.